On his first day with a robotics team, Kwame is told to turn on the project's optional scan in Claude Code. He creates the file a colleague mentioned, carries on in the same session, and wonders whether that was enough.

The team's scan follows the flag-file hook pattern from the hook-development reference in the plugin-dev toolkit. In it, a hook script does its work only if a particular file, the flag file, exists. Creating that file enables the hook and deleting it disables the hook:

```bash
# Enable the hook
touch .enable-security-scan

# Disable the hook
rm .enable-security-scan
```

Kwame missed one step. The reference warns that Claude Code must be restarted after flag files are created or removed for hooks to recognize the change. The same restart applies when he later runs `rm` to switch the scan off.